A sales operations lead at a small manufacturer wants meetings from Google Calendar to end up as call records in Salesforce. He assumes this means a connector, API credentials and a request to the IT team, whose queue is weeks long, so the idea has sat on his list since spring.

None of that setup is needed with Claude in Chrome, which is available to all paid plan users. Claude works through browser use: it operates the calendar and the CRM in the browser sessions that the user already has open. There is no API configuration, no integration to configure and no IT ticket. A rep who is logged into Google Calendar and Salesforce in Chrome can ask Claude to read meetings, look up contacts and create activity records.